Starting audio and video in the Zoom Video SDK for Windows is safe once the session has been joined. At that point the Zoom plugin's "SDK Architecture Pattern" guide calls `sdk->getAudioHelper()->startAudio()` and `sdk->getVideoHelper()->startVideo()`. It also shows the app its own video by subscribing through the local user's canvas:

```cpp
sdk->getSessionInfo()->getMyself()->GetVideoCanvas()->subscribeWithView(selfHwnd, aspect, resolution);
```

All three calls are placed in the delegate's session lifecycle callback `onSessionJoin`.